Whenever the reservation function in a parking app rejects a malformed date, the developer's code ends the chat with "Something went wrong." The driver has to start over, and Claude never learns what failed.

Tool use on the Claude API has a way to report failures: send the error text back in a `tool_result` block with `is_error: true`. That flag is the only difference from a successful result.

In Python, inside the loop over Claude's `tool_use` blocks, where `run_tool` is the app's own function:

```python
try:
    result = run_tool(block.name, block.input)
    tool_results.append({
        "type": "tool_result",
        "tool_use_id": block.id,
        "content": json.dumps(result),
    })
except Exception as exc:
    tool_results.append({
        "type": "tool_result",
        "tool_use_id": block.id,
        "content": str(exc),
        "is_error": True,
    })
```

A model such as `claude-opus-5-6` receives the flag and the message. It can then retry with corrected input, ask the driver for clarification, or explain the limitation.